`$seenEventIds` is a PHP array, keyed by event ID, that removes duplicates when a client reconnects to a Claude Managed Agents session through the SDK's beta namespace. The first loop fills it from the listed history. The second loop reads `$stream`, the live stream already opened with `streamStream()`, and does `continue` for any ID that is set. A new event is marked as seen and then handled.

```php
$seenEventIds = [];
foreach ($client->beta->sessions->events->list($session->id)->pagingEachItem() as $event) {
    $seenEventIds[$event->id] = true;
}

foreach ($stream as $event) {
    if (isset($seenEventIds[$event->id])) {
        continue;
    }
    $seenEventIds[$event->id] = true;
    // handle the event
}
```